**Comparison: Claude's part and the advisor's part in a rebalance review**

Anthropic's Claude for Financial Advisors plugin has Claude gather, compare and present information while the advisor exercises judgment. The portfolio-rebalance-review skill applies that split at five points.

| Question | What Claude does | What stays with the advisor |
|---|---|---|
| Which model, when none is assigned? | Offers a short shortlist bracketing the household's asset-class split, naming each model's purpose, instead of reciting BlackRock Advisor Center's bulk lineup | Picks the model and risk profile; the mapping is left out until then |
| What matches each holding? | Tabulates current holding → model position → fit (matched, close substitute, orphan) | Sees "— none in model" for an orphan, never a substitute Claude picked |
| Is a loss sale a wash sale? | Flags a paired buy tracking the same or a substantially similar index, such as BND → AGG, and never calls a pairing safe | Confirms it, or has the tax preparer confirm |
| Should a concentrated, large-gain position be sold? | Notes beside the row that selling realizes the gain and forfeits any step-up in basis at death | Weighs that against the client's circumstances |
| Is anything saved? | Writes only Step 2b's portfolio for analytics and, on request, Step 4b's proposed book | Must agree before either save |

Several limits accompany the table. Claude never falls back to stock risk-based sleeves, and it presents BlackRock suggestions as options Advisor Center is offering. It checks reported dividend or capital-gain reinvestment on positions sold at a loss, since automatic reinvestment inside the 30-day window can trigger a wash sale, and mentions reported disallowed losses. It never estimates a client's health or holding horizon. Standalone portfolio saves, proposals and model writes are out of scope.